A bookkeeper who serves small shops is skeptical when a client says TurboTax now explains results with AI. He asks how much actual tax material sits behind the product, and whether it covers businesses as well as individuals.

Anthropic's case study on Intuit gives the figures. Intuit's tax engine codifies more than 100,000 pages, including descriptions and interpretations of the tax code. It also codifies more than 15,000 federal and state tax forms. Those forms are for both individual and business tax filers in the U.S.

Intuit combines this tax knowledge engine with Claude's natural language capabilities to produce its explanations. The case study also says Intuit customers know they can count on TurboTax to be up to date on the latest tax laws.